**Compose restore: command for the sandboxes?**

*Self-hosted Claude Managed Agents on Docker Compose. Backup loaded, server started, revoked keys revoked again. Next?*

Bring the sandboxes back. First start any workers that you stopped. Then return to your first terminal, the one where you've been running `docker compose`, and start the rest of the stack:

```bash
docker compose up --build -d
```

Avoid the second terminal that you pointed at your server as a client, because `docker compose` there would pass your client's variables to the server.

Before you run the command, save any `/workspace` files that you want from sessions created since the backup. Starting the sandboxes deletes them permanently, and turning idle cleanup off doesn't change that.